To retrieve the attachments on a Zoom Contact Center engagement, an app calls the API named Get an engagement's attachments. The Zoom plugin for Claude in anthropics/knowledge-work-plugins, in its reference of classic OAuth scopes, ties that API to the scope for viewing contact center attachment information. The scope has no other associated API, and its name is `contact_center_attachment:read:admin`.